Replies in Yusuf's terminal have begun to stutter, appearing a few lines at a time with long pauses, and now and then a chunk shows up unformatted. He recently added a script that restyles Claude Code's replies by calling a slow remote formatter.

The script is a `MessageDisplay` hook, which runs on each batch of newly completed lines while an assistant message streams. In the terminal, Claude Code waits for the hook to return before it displays each batch, so a slow hook delays every batch it handles. The default timeout for this event is 10 seconds. If the hook fails or times out, Claude Code displays the original text, which explains the unformatted chunks.

Yusuf's fix is to keep the hook fast, for example by replacing the remote call with a quick local text transformation.